**Where an equivalence check on badly formed input stops**

Every round of testing could invent new broken records, such as a stray tab, a blank line, a wrong length or letters in a numeric field, and a legacy system tolerates each with its own oddity. Two conditions allow Claude to try them: `analysis/$system/INTENT.md` is missing, or its "What must stay true" part demands an exact match, quirks included. In any other case the new inputs stay valid for their format, and a single `leftOut` line records the omission with its reason, so a person sees the limit. This rule belongs to `/code-modernization:modernize-verify` in the Code Modernization plugin.